**Q: Is the 30 MB cap on custom Agent Skill uploads to the Claude API per file? My bundle has four 10 MB reference files, each well below it.**

No, the cap applies to the whole upload. Agent Skills are folders of instructions, scripts and resources built around a `SKILL.md` file, and the 30 MB limit counts every file in that folder together, at uncompressed size. Four 10 MB files add up to 40 MB, so your bundle is over the limit. Zipping it doesn't help, because the compressed size isn't what is measured.

A separate limit applies when you use Skills: one Messages API request can list at most 20 Skills in its `container` parameter.